Ibrahim builds warehouse software on top of a Model Context Protocol (MCP) server that reports events. He does not know what kinds of events exist, and he has begun writing a small client with its own paging loop just to find out.

The MCP Inspector CLI already does this. `events/list` needs no companion flags and returns every event type across all pages, so no loop is required. Once he has a name, `events/poll` performs one poll of one event type. It requires `--event-name` and optionally takes `--event-arg` and `--cursor`.

```bash
mcp-inspector --cli node build/index.js --method events/list
mcp-inspector --cli node build/index.js --method events/poll --event-name <name>
```

Each poll is a single request followed by an exit. The streaming method `events/stream` is rejected, because a process that exits can't hold a stream open.